Consider a platform whose proxy copies incoming HTTP headers from end customers onto the calls it makes to Claude Models on Google Cloud (Google managed). With Enterprise Frontier Safeguards (EFS, in beta) turned on, one header can't simply be copied. The proxy has to replace its value with the stored `uprof_` profile ID of the end customer behind the request. That header is `anthropic-user-profile-id`.